**Keeping the MCP client out of an interaction**

Sometimes a Model Context Protocol (MCP) server needs the user to deal directly with a website, such as entering credentials or authorizing a third party through OAuth. The exchange then takes place only between the user and that site, and the client's knowledge ends at whether consent was given. This is how URL mode elicitation works in protocol version `2026-07-28`. It differs from form mode elicitation, where the client collects the structured data from the user itself and returns it to the server.